Priya runs the backend for a travel-booking site, and her alert channel keeps showing "429 from Claude" with nothing else. Her handler records only the HTTP status, so she cannot tell one kind of rejection from another.

The Claude API Messages endpoint (`POST /v1/messages`, beta Create a Message) puts a more specific code in the response body, at `error.details.error_code`. These three codes all arrive with HTTP status 429:

- `enforced_spend_limit_reached`
- `ramp_limit_exceeded`
- `schema_compilation_rate_limit_exceeded`

`contract_spend_limit_reached` is also a 429. Priya should log `error.details.error_code` next to the status and group her alerts by it.

On a streaming call, these statuses apply when the API rejects the request before the stream starts. After that the status is already 200, so a later error comes through the stream. She identifies it by `error.details.error_code` if it has one, and by `error.type` if not.